An account manager corrects the same awkward greeting in drafts from three different assistants and asks whether one correction could reach them all. In the Nakama, the fleet of agents that Shahboz Ibragimov of Anthropic's Japan team runs on Claude Managed Agents, every agent reads and writes the same memory store, a shared knowledge base that lets any agent use the others' learnings.

His October 2026 article explains what goes into it. The agents compare the drafts they wrote with the emails he sent and save each difference as a note on how he would phrase it. They also keep new information found in internal docs and official websites while researching an answer. He wrote that after he fixes a phrasing once in drafts from Henji, his inbox reply agent, both Sabaki (lead triage) and Nokori (end-of-day follow-ups) stop making the same mistake.